**Memory portability in the Claude apps**

Memory moves in two directions between Claude and other AI providers. An import brings into Claude the memories that another AI provider has stored about a person. An export takes Claude's memory out, either as a backup or for migration to another service.

Imports are offered on the web and in Claude Desktop, on the Free, Pro, Max, Ultra, Team, and Enterprise plans. One group is excluded: Enterprise organizations that use the legacy memory experience can't currently import memory.

The exclusion makes sense once the two experiences are distinguished. Claude has an improved experience for memory from chats, available on all six of those plans, and a small number of users on them still have the earlier, legacy version. The labels in Settings show which one an account has:

| What appears in Settings | Experience |
|---|---|
| Settings > Memory | New |
| "Generate memory from chats" in Settings > Your Claude (updated Settings layout) | New |
| Memory in Settings > Capabilities | Legacy |
| "Generate memory from chat history" (updated Settings layout) | Legacy |

The two setting names differ only in their ending, so "from chats" and "from chat history" need a careful read.

An import has three steps. The person first exports their memory from the AI service that they use now, by running a prompt in a chat there. Next they open the import flow that is built into Claude. Last, they paste the exported text into that flow and submit it. Memory imports are experimental and still in active development, and Claude may not always incorporate the imported memories successfully.